Breaking character, where Claude slips out of the persona that an application assigned, is something prompts can guard against ahead of time. The developer thinks through the situations that commonly come up, decides what the character should say in each, and writes those pairs into the prompts. Providing common scenarios with their expected responses like this is the technique of preparing Claude for possible scenarios, used in role-based applications.